`related_incidents` and `past_incidents` are two read paths under a PagerDuty incident, both listed in the endpoint reference of the pagerduty-api skill in Anthropic's claude-tag-plugins repository. The first returns related incidents grouped by machine learning (ML). The second returns past incidents that are similar to the one named by `{id}`.

```
GET /incidents/{id}/related_incidents
GET /incidents/{id}/past_incidents
```